`InstructionsLoaded` is a Claude Code hook event that fires whenever a `CLAUDE.md` or `.claude/rules/*.md` file enters context. It fires at session start for files that load eagerly, and again later for files that load lazily. Lazy loads include Claude accessing a subdirectory that holds a nested `CLAUDE.md`, and conditional rules whose `paths:` frontmatter matches. In Claude Code v2.1.346 or later, the event also fires when Claude reads `AGENTS.md` directly.